# How to List Purview Label Changes and Product Data Deletion Requests with the Claude Compliance API

Two organization-wide actions can be retrieved together from the Claude Compliance API's activity feed: edits to the organization's list of blocked Microsoft Purview sensitivity labels, and requests to delete a product's data.

**1. Filter by type.** Pass both types in `activity_types[]`. That parameter cannot be combined with `exclude_activity_types[]`.

```
GET /v1/compliance/activities?activity_types[]=org_purview_sensitivity_label_updated&activity_types[]=org_product_data_deletion_requested
```

**2. Read the direction of each label change.** On `org_purview_sensitivity_label_updated`, check `action`. The value `"blocked"` means that the label was added to the organization's list of blocked labels. The value `"unblocked"` means that it was removed from the list, either on its own or as part of unlinking the tenant. The third possible value is `"unspecified"`.

**3. Identify the label.** Two required strings do this. `label_id` is the ID of the sensitivity label in Microsoft Purview. `entra_tenant_id` is the directory (tenant) ID of the Microsoft Entra tenant that the label belongs to.

**4. Read each deletion request.** An `org_product_data_deletion_requested` activity means that deletion of a product's data was requested for all members of the organization. The required `product` field names the product whose data is to be deleted, and it is either `"claude_duet"` or `"unspecified"`. The activity records the request for deletion.

**5. Keep paging.** A page can hold fewer than `limit` activities while `has_more` is `true`. Continue until `has_more` is `false`.